Before adding anything to his setup, Tomasz, a graduate student who maintains his lab's data pipeline, likes to know what pieces come with it and whether any of them run on his own laptop. He is considering a Claude plugin that moves credentials out of committed `.env` files.

The plugin is 1Password Developer Tools, and its Claude marketplace listing answers him under "What's included". Two components are named:

- `1password`, which the listing marks as "Runs on your computer".
- `1password-environments`, which manages secrets in 1Password Developer Environments, the place where the plugin imports and mounts secrets, API keys and tokens.

So the component listed as running on Tomasz's machine is `1password`, and the one described as handling his secrets is `1password-environments`.